A developer advocate notices someone filing thoughtful issues on his company's open-source project. All he has is the person's GitHub username, and he pastes it to Claude hoping for a profile.

The handle alone will not locate the person. According to the contact-research skill in the Common Room plugin, no filter on Common Room's Contact records takes a LinkedIn, Twitter/X or GitHub handle. The skill therefore has Claude ask for something it can query: an email address, or a name and company. An email is matched with `memberEmail` `eq` the full address, the most reliable option, while a name and company are matched with `fullName` `like` the name and `companyWebsite` `eq` the company's domain. The advocate's next step is to supply one of those.